**What to install before running the reserve review**

Fixing the workbook and writing the filing narrative are the two later stages of Claude Academy's reserve review workflow, and each takes place in a different add-in. A user planning to follow the workflow through to the filing memo therefore installs two things. The workbook corrections call for the Claude for Excel add-in, and drafting the narrative calls for the Claude for Word add-in.